**Briefing: tie-outs across tabs in the 3-statement-model skill**

**Subject.** A tie-out confirms that a figure on one sheet agrees with its counterpart on another. The 3-statement-model skill, published by Anthropic in the anthropics/financial-services repository, sets many such checks for Claude when it completes an Excel model of the Income Statement, Balance Sheet and Cash Flow Statement.

**General linkage rules.** Values shown on several tabs must be linked, not duplicated. Period labels must line up on all tabs. Each schedule's total must tie to its corresponding line item on the main statements.

**Supporting schedules.** These are the schedules behind statement lines. The skill checks that each opening balance equals the prior period's closing balance and that the roll-forward logic is complete: Beginning + Additions - Deductions = Ending. Schedule totals tie to main statement line items, and the assumptions used in calculations match the Assumptions tab.

**Cash Flow Statement.**

| Item | Must agree with |
|---|---|
| Net Income at the top of CFO (cash flow from operations) | Income Statement Net Income |
| Non-cash add-backs such as D&A and SBC | Their source schedules or statements |
| CapEx | The PP&E schedule or fixed asset roll-forward |
| Financing activities | Changes in Balance Sheet debt and equity accounts |
| Ending cash | Balance Sheet cash |
| Beginning cash | The prior period's ending cash |

**Sign check.** Working capital changes must carry the correct sign. When a working capital asset increases, the skill treats the change as a use of cash, so it appears as a negative number.